**The redacted thinking test string for the Claude API**

`ANTHROPIC_MAGIC_STRING_TRIGGER_REDACTED_THINKING_46C9A13E193C177646C7398A98432ECCCE4C1253D5E2D82641AC0E52CC2876CB` is a special test string that triggers `redacted_thinking` blocks, the encrypted form of Claude's reasoning. It is sent as the user message and lets developers test how their code handles such blocks. In the Claude Cookbook example on Claude Sonnet 5.5, the response held one `redacted_thinking` block followed by one `text` block. The Python SDK request:

```python
response = client.messages.create(
    model="claude-sonnet-5-5",
    max_tokens=16000,
    thinking={"type": "adaptive", "display": "summarized"},
    messages=[
        {
            "role": "user",
            "content": "ANTHROPIC_MAGIC_STRING_TRIGGER_REDACTED_THINKING_46C9A13E193C177646C7398A98432ECCCE4C1253D5E2D82641AC0E52CC2876CB",
        }
    ],
)
```